**What fallback credit saves**

Fallback credit applies when a developer builds the retry for a refused Claude API request instead of relying on a ready-made approach. The first request ends with the stop reason `refusal`, and the application sends it again to a fallback model. Fallback credit can keep the developer from paying the prompt-cache cost twice across those two attempts. It helps only where it is supported, so confirm support for the setup in use.